No new content format has to be learned to add an operator instruction inside a Claude Messages API history. Code that already builds `user` and `assistant` turns from either a simple string or content blocks can build this entry the same way, with only the role changed to `"system"`. Position sets the timing, since the instruction holds from that place in `messages` onward. The entry is called a mid-conversation system message, and it requires a supported model such as Claude Opus 5.6.

```json
{ "role": "system", "content": "From now on, every suggestion must include explicit type annotations." }
```